**Four GKE mistakes with `cma-sandboxes`, ordered by how late they surface**

`cma-sandboxes` is Anthropic's Helm chart for running each Claude Managed Agents (beta) session in its own pod. On Google Kubernetes Engine (GKE), configuration errors show up at different times.

**At install time: a required setting is missing.** The install fails unless the values file has `platform`, `egress.clusterCIDRs`, and `egress.cmaServer.public`. For GKE the platform value is `gke`; `eks` is for Amazon EKS and `generic` covers all other clusters.

**After a clean install: the DNS setting is missing.** New Standard clusters default to kube-dns with NodeLocal DNSCache. Helm reports success without a `gke` setting, but sandboxes can't resolve hostnames. The required setting is `gke: {dns: nodeLocalCache, kubeDnsUpstreamIP: <address>}`, and this command prints the address:

```bash
kubectl -n kube-system get svc kube-dns-upstream -o jsonpath='{.spec.clusterIP}'
```

**When a values file is reused: the DNS setup differs.** Clusters on Cloud DNS, Autopilot among them, take `gke: {dns: cloudDns}` with or without the cache. Clusters on kube-dns without the cache take no `gke` setting. For a Standard cluster, read the **DNS provider** field on its page in the Google Cloud console. On kube-dns, `node-local-dns` pods in the output of `kubectl -n kube-system get pods` mean that the cache is running.

**Much later: the cluster upgrades itself.** The chart requires GKE 1.35, or a 1.36 version from 1.36.3-gke.1767000 onward, and sandboxes can fail after an automatic upgrade to the next minor version. A maintenance exclusion that blocks minor upgrades prevents this, though at most until the current minor version's end of support. Before the exclusion ends, perform the upgrade yourself with "Upgrading a GKE cluster" in the chart's install guide on GitHub.